**Q: I administer the SSH machines our developers connect to from Claude Desktop. What helper version and launcher contract numbers go with v20.24353.0?**

For administrators of SSH hosts, Claude Desktop v20.24353.0, released on 2027-01-05, listed these values:

- SSH helper version: `b1ed95ffed62b0c8bc4407649cafdd5df48a5df8`
- SSH host launcher contract for sessions: 1
- SSH host launcher contract for plugin commands: 2

The helper version is a long hexadecimal identifier, so don't confuse it with the app version (20.24353.0) or with the Claude Code version bundled in that release (2.1.359). The two launcher contracts are numbered separately, with 1 applying to sessions and 2 applying to plugin commands.